**My request mixes the browser toolset with my own tools. How can I tell which of Claude's calls are meant for the browser?**

Check `toolset_name`. With the browser use tool (`browser_toolset_20260801`) on the Messages API, every browser `tool_use` block carries `"toolset_name": "browser"`, while `name` holds the specific member tool, meaning the individual operation, such as `navigate` or `read_page`:

```json
{
  "type": "tool_use",
  "id": "toolu_01NRLabsLyVHZPKxbKvkfSMn",
  "name": "navigate",
  "toolset_name": "browser",
  "input": { "url": "https://example.com/docs" }
}
```

So `toolset_name` tells you that the call belongs to the browser, and `name` tells you which action to perform. A response containing these blocks has a `stop_reason` of `"tool_use"`.